The 3-statement-model skill in Anthropic's anthropics/financial-services repository has Claude validate cross-tab linkages, meaning the connections between worksheets in a financial model, with three checks. Values that appear on multiple tabs must be linked, not duplicated. Totals on supporting schedules must tie to the corresponding line items on the main statements. Period labels must align across all tabs. These checks form part of Step 3, Validating Formulas.